Freight quotes at a shipping brokerage come from a Claude-powered calculator that sometimes stacks surcharges in the wrong order. Letting Claude reason first would help. The brokerage's account runs under zero data retention (ZDR), so the developer checks each feature's eligibility before adopting it.

Thinking, the Claude Platform feature that has Claude work through a problem before answering, is ZDR eligible. One qualification comes with that status: restrictions apply to Covered Models, so she should confirm whether the model she calls is in that group. The applicable endpoint is `/v1/messages` with `thinking`, which is what this Python SDK call to Claude Opus 5.6 uses:

```python
import anthropic

client = anthropic.Anthropic()

response = client.messages.create(
    model="claude-opus-5-6",
    max_tokens=16000,
    thinking={"type": "adaptive"},
    messages=[{"role": "user", "content": "Base rate $900, 10% fuel surcharge on base, $75 liftgate fee. Total?"}],
)
```